Once a message batch has ended, a PHP program that uses the Claude API still has to collect what each request produced. The Claude PHP SDK does this by iteration: pass `$batch->id` to a method on `$client->messages->batches` and loop over the return value with `foreach`. The shorter name that may come to mind, `results()`, doesn't exist. The method to call is `resultsStream($batch->id)`, and it has no alternative.

```php
$stream = $client->messages->batches->resultsStream($batch->id);

foreach ($stream as $entry) {
    echo $entry->result->type, "\n";
}
```